Developers working on the Claude API or on Claude Models on Google Cloud (Anthropic managed) have a stable tool for finding out why a prompt cache missed. On both platforms, it takes the previous response's `id` and reports where the new request departed from the earlier one. The tool is cache diagnostics, and its overall feature status is stable as well.